**Q: Can other skills in Claude for Manufacturing kick off a supplier RFQ, or does it only start when a buyer asks?**

Both happen. The `supplier-quote-request` skill, which asks suppliers to quote through an RFQ (request for quote), accepts three kinds of trigger. One is a direct request to source a part. Another is a supplier-caused nonconformance flag from the `root-cause-capa` skill, provided that the flag has been approved. The third is an outside process or bought-in item on a quote, coming from `quote-build`, `rfq-to-quote` or the estimator; that trigger is given as an inquiry reference, a line and an operation.